**Cache hits, bounded tokens and a task the agent remembers**

Long-horizon computer use sessions have three needs: frequent prompt cache hits, an input size that stays far from the context window limit, and enough retained history for the agent to stay on task. According to Anthropic, a typical session on Claude gets all three, with cache hits on the vast majority of turns, when a particular combination is in place. That combination, set out on May 13, 2026, is cache breakpoints, a cache-aware rolling buffer for screenshots, and server-side compaction with a matching client-side truncation pass.